Both the Skill you define for Claude and the data from executing it are kept according to Anthropic's standard retention policy. A developer might expect a zero data retention arrangement, abbreviated ZDR, to override that policy, but it does not extend to this feature. When working out which parts of a Claude Platform integration fall under ZDR, count Agent Skills as not covered.